Delete project, used through the Compliance API (Claude Enterprise only) on a project in the new projects experience, can affect two kinds of chats: chats of an upgraded classic project, and chats opened from a Cowork session. A classic project is the kind that bundles chats. The affected chats can be in any project or in none, and the delete response does not name them.